**A policy you never typed appears on an entry**

Suppose a toolset is sent with `auto` and one per-tool entry that has no policy. That entry is saved with `auto`, taken from the toolset in the same request. Later you read the agent, switch the toolset to `always_ask`, and return the entry unchanged: it stays on `auto`. Both outcomes follow the rules for `configs` entries (`Configs` in C# and Go) in the beta of Claude Managed Agents on Amazon Bedrock.